Mutual, one-sided, or prevailing-party: these are the forms of fee-shifting that Claude is asked to distinguish when an NDA has a provision on attorneys' fees. The verdict comes from the legal team's playbook, kept in the plugin's CLAUDE.md file. Which law governs the agreement is judged from that file too, by reading `## Playbook` and then `Governing law and venue`. Both steps belong to nda-review, the NDA triage skill in Anthropic's commercial-legal plugin, published in the claude-for-legal GitHub repository.